Getting `nil` from `parsed_output` while using `BetaAutoResumeMiddleware` (beta) in the Anthropic Ruby SDK can mean the answer is still cut off. The method looks only at `content`, so it finds nothing unless a complete text block directly precedes the truncated one. Auto-resume does not always finish a turn: the API leaves some requests unresumed, such as those with a small `max_tokens`. A failed resuming request is different, since its error is raised from your call. For a turn that was not resumed, look for the truncated block in `incomplete_content`.